**Q: I have an accession number from a paper and want the raw reads. I also have a gene I know little about and want a broad picture of what it's linked to. Can Claude Science do both?**

Yes, with two of the pre-built Python database skills that Anthropic ships in Claude Science, as long as they are enabled.

The accession number goes to `ena-database`, which retrieves raw sequence data by accession from the European Nucleotide Archive. That data includes FASTQ reads, assemblies, and sample metadata.

The unfamiliar gene is a job for `harmonizome-database`. Its source is Harmonizome, and it is meant for asking what a gene is associated with across 170+ functional genomics resources at once.